**Q: Some of my Claude API calls stream and some don't. Both use fast mode with a fallback model for refusals. Can one check confirm the speed for both kinds?**

A: Only partly. The field to read is `usage.speed`, which reports the speed that ran, and it answers your question for non-streamed responses. Streams have a gap. There, `usage.speed` keeps whatever value the first event carried. If the first model declines partway through and a fallback model picks up the response, the value doesn't update, and no other field exposes the speed of that later model. So for a streamed response that was handed over midway, treat `usage.speed` as a description of how the stream began, and record the fallback's speed as not reported.